A library kiosk lets Claude search the catalog. To keep things tidy, the Java developer declared the class describing the search function inside her `KioskService` class, with no modifier. When Claude asks for a search, its parameters cannot be turned into an instance of that class.

The cause is the kind of class. In the Anthropic Java SDK, a tool class, whose name and fields define a function Claude can call, must be a top-level class or a `static` nested class. The SDK deserializes tool inputs into class instances with the Jackson Databind library (`com.fasterxml.jackson.databind`), and Jackson Databind cannot instantiate non-static inner classes.

Adding `static` to the nested declaration meets the requirement:

```java
class KioskService {

    @JsonClassDescription("Search the library catalog")
    static class SearchCatalog {

        @JsonPropertyDescription("The title to look for")
        public String title;
    }
}
```

Moving `SearchCatalog` out of `KioskService` to become a top-level class is the other valid option.